**`/bin/sh: node: command not found` from a Claude Code plugin hook**

`/bin/sh: node: command not found` is an error that can appear in a plugin hook's stderr in the Claude Code transcript, under a `<hook name> hook failed` notice or after `hook error: Failed with non-blocking status code:`. The shell couldn't locate the `node` command that the hook calls. Install Node.js, or add it to the `PATH` of the terminal you start `claude` from.